# Which subagent limit do you need? A Claude Agent SDK decision guide

Subagents are separate agent instances spawned by your main agent. Claude chooses for itself when to spawn them and how many, and each one may spawn more, so one prompt can branch into a tree of agents. All of those agents make their own API requests, which count toward the query's `total_cost_usd`. The SDK offers three caps on that growth.

**If the concern is subagents spawning subagents, limit depth.** Set the environment variable `CLAUDE_CODE_MAX_SUBAGENT_SPAWN_DEPTH`. The default is `3` layers below the main agent, and Claude Code prevents a subagent in the bottom layer from using the Agent tool to spawn others. A value of `"1"` stops subagents from using the Agent tool to spawn others.

**If the concern is too many agents running together, limit concurrency.** Set `CLAUDE_CODE_MAX_CONCURRENT_SUBAGENTS`, which by default allows up to `64` at once. When the limit is reached, Claude Code refuses the next spawn with `Concurrent subagent limit reached`. That text shows up in a `tool_result` block in the message stream, and Claude receives the same block as the Agent tool's result.

**If the concern is cost, limit spend.** Use `maxBudgetUsd` in TypeScript or `max_budget_usd` in Python. No spend limit exists by default. The cap counts the call's own spend, with subagent requests included.

Depth and concurrency go into the `env` option, while spend is set directly as a query option. All three can be combined on one query.

**Version check.** This behavior applies to TypeScript SDK v0.3.219 and Python SDK v0.2.127 and later, which bundle Claude Code v2.1.219 or later. Earlier releases lack some of the limits or default differently, so upgrade before you rely on them to bound a run.